**Do I need separate tool definitions for clicking, typing and screenshots when I set up the computer toolset?**

One entry covers them. In the Claude Messages API, the computer toolset is a single item in the `tools` array that declares the entire computer tool family. Its `type` is `computer_toolset_20260801`, and it has no `name`.

```json
[{"type": "computer_toolset_20260801"}]
```

The model is served the family's tool, whose members include `left_click`, `type` and `screenshot`. To narrow that down, use the entry's `configs` object, which holds overrides keyed by member name. Any member you disable there is removed from the tool's schema before it is served to the model.